An admin who wants a complete account of the GitHub access that a Claude Tag Bundle gives Claude in Slack can't get it from the Bundle's repository lists alone, because some access can sit outside them. The lists in question come back from a single read in the Claude Tag API (beta, Claude Enterprise organizations only): write access entries arrive in `repositories`, and read-only entries arrive in `read_only_repositories`. Treating that response as a full audit would miss any access that the two fields leave out.